An analyst at a property firm is automating a monthly report in which nothing can be summarized until the figures have been gathered and checked. One AI agent doing everything at once keeps making mistakes.

His task has dependencies: step B needs step A's output. Anthropic's article "Common workflow patterns for AI agents—and when to use them" (March 5, 2026) names the sequential workflow as the pattern for this. Tasks run in a predetermined order. Agents at each stage process inputs, make decisions, make tool calls as needed, then pass results to the next stage, so outputs flow linearly through the system.

The tradeoff is added latency, because each step waits for the previous one. The benefit, according to Anthropic, is that accuracy can improve because each agent focuses on one specific subtask instead of trying to handle everything at once.